`reference_id` works as a join key across two systems. An AI security server, the verdict-returning endpoint in Inference hooks for Claude Enterprise organizations, returns the value, and Anthropic carries it on the `inference_hooks_request_denied` compliance activity that it records for each denial. If the server saved the same `reference_id` alongside the verdict in its own store, any denial shown in the Activity Feed can be matched to the corresponding internal record.